An interface that gives each subagent its own panel of live text needs one connection per subagent, since Claude Managed Agents (beta) places a subagent's previews on that subagent's own thread stream. The request for such a panel, with the brackets percent-encoded, looks like this:

```text
GET /v1/sessions/{session_id}/threads/{thread_id}/stream?event_deltas%5B%5D=agent.message
```

The opt-in parameter used there, `event_deltas[]`, is equally valid on the other stream endpoint, the session-level `GET /v1/sessions/{session_id}/events/stream`.